A refused custom tool call in Claude Managed Agents never gets executed by the client and never gets a `user.custom_tool_result` from it. What differs is who made the refusal. When the call reaches your TypeScript loop (beta SDK namespace) already refused, the server handles the reply and your code stays silent. When the call arrives awaiting approval and the approver says no, your code has to report that decision with one event. The first situation is an `agent.custom_tool_use` event whose `evaluated_permission` is deny. The second is `evaluated_permission: "ask"`, answered by a `user.tool_confirmation` carrying `result: "deny"`.